The MCP meeting calendar, found at meet.modelcontextprotocol.io, is one of the communication channels of the Model Context Protocol (MCP) project. It lists the project's open group meetings and its maintainer meetings. Agendas and notes for meetings are kept in a different place, the Meeting Notes categories of GitHub Discussions in the modelcontextprotocol/modelcontextprotocol repository.